A consulting firm closes client projects with an offboarding workflow that takes each project's Slack channel out of Claude Tag. One run logs a `503`, and the on-call developer can't tell whether the channel is gone, half gone, or untouched.

It is untouched. In the Claude Tag API, a beta limited to Claude Enterprise organizations, removing a channel usually needs Claude to be off, so the API checks whether Claude is on. When it can't read the settings that it needs for that check, the request returns `503` and removes nothing.

The remedy is to send the same removal request again. The workflow should keep the channel marked as pending and retry. That handling differs from a `400` with `slack_channel_enabled`, which means that Claude is on and must first be turned off on the channel itself.